Kofi automates customer email for an events company with one enormous prompt that sorts, drafts, checks and translates. When a reply comes out wrong, he cannot tell which step failed. The "Agents and workflows" section of the Claude Academy course "Claude on Google Cloud" covers architecture patterns for autonomous AI systems: parallel execution (also called parallelization), operation chaining, conditional routing and effective debugging strategies. Kofi could study routing for sending refund and booking emails down different paths, chaining for drafting and then checking, and parallelization for steps that can run side by side. The debugging strategies address his trouble locating failures. The course works with Anthropic models through Google Cloud's Agent Platform.